A firmware student sees parse errors on his ESP32 whenever the Claude desktop app sends a longer message, because he parses each Bluetooth packet the moment it arrives. The Hardware Buddy BLE Protocol, which the Claude desktop apps use over Bluetooth LE, frames messages by line and not by packet. Everything on the wire is UTF-8 JSON, one object per line, terminated with `\n`. A line can span several packets, so his device has to accumulate incoming bytes until it sees `\n` and only then parse. Sending is simpler. Notifications fragment at the MTU boundary, the size limit of a single packet, and the desktop reassembles multi-packet lines on its end. His device can just send the bytes, with each JSON object ending in `\n`.